**`workspaces.members.add` and `workspaces.members.list` (Anthropic Python SDK, beta)**

`client.beta.organization.workspaces.members.add(workspace_id, **params)` adds a user to a workspace. It sends POST /v1/organizations/workspaces/{workspace_id}/members and returns a `BetaWorkspaceMember`. `client.beta.organization.workspaces.members.list(workspace_id, **params)` lists the members of a workspace by sending GET on the same path, and it returns `SyncPage[BetaWorkspaceMember]`. Both beta methods take the workspace ID as their positional argument.

```python
# client: an SDK client; params: request parameters
client.beta.organization.workspaces.members.add(workspace_id, **params)
client.beta.organization.workspaces.members.list(workspace_id)
```